# Pre-Publication Checklist for a Job Post

A finished draft can be checked against the Job Post Structure Guide, the reference file that the job-post-builder skill in Anthropic's Small Business plugin gives Claude for writing job posts. The items below draw on the guide's rules for length, language, pay and the closing line.

**Word count**
- [ ] The post falls between 400 and 700 words, which the guide calls the sweet spot.
- [ ] It is not under 300 words, where the guide says a post feels thin.
- [ ] It is not over 900 words, where the guide says a post loses candidates.

**Inclusive language**
- [ ] No "rockstar", "ninja", "guru" or "hustle culture" signals appear.
- [ ] No unnecessary degree requirement remains where experience is a valid substitute.
- [ ] The wording is free of gendered language.
- [ ] The Flesch-Kincaid grade level, a readability measure, is in the target range of 10–12.

**Compensation + Benefits**
- [ ] When the user gave compensation details, the post shows the salary range, equity if it applies, and three to five standout benefits.
- [ ] When the user gave none, the heading and its contents are absent altogether.
- [ ] No salary range has been made up to fill the gap, since the guide tells Claude not to invent one.

**How to Apply**
- [ ] The instruction is a single clear sentence.
- [ ] It gives a link or an email address.
- [ ] It puts no hoops in the candidate's way.